Two engineers at a wind-farm maintenance company are given the same link by a teammate. One of them can read about running agents on the company's own servers, and the other sees only a note about access. Both have Claude Console accounts.

What they want is self-hosted Claude Managed Agents, and access to it is by request. A company without access asks its Anthropic account team for it. When a Claude Console organization already has access, a member of that organization doesn't need a new request. The second engineer belongs to such an organization, so the fix is short: sign in to the Claude Console at https://platform.claude.com, switch to the organization that has access, and reload the page. If none of the engineer's organizations had access, contacting the Anthropic account team would be the route.